**I'm logging MCP calls from the Messages API. Where does the tool's output end up, and how do I pair it with the call? I assumed results are always plain text.**

The beta MCP connector, which lets the Messages API call tools on remote Model Context Protocol servers, puts the output in an `mcp_tool_result` block:

```json
{
  "type": "mcp_tool_result",
  "tool_use_id": "mcptoolu_014Q35RayjACSWkSj4X2yov1",
  "is_error": false,
  "content": [
    {
      "type": "text",
      "text": "Hello"
    }
  ]
}
```

Pair them by ID: `tool_use_id` matches the `id` of the `mcp_tool_use` block that records the call. The boolean `is_error` flags an error result. Text isn't the only possibility, though. The `content` array holds `text` blocks, and it also holds `image` blocks when you get images from MCP tools, which takes the `mcp-client-2026-11-21` beta header.